A flashcard generator for language learners already has a folder of graded test cases, and its developer reruns them by hand after every tweak to the model or settings, looking for a cheaper setup on the Claude API. Claude Code can run that search itself through the `hillclimb` command of the Claude API skill. Two conditions apply. It comes second, after the skill's `cost-optimize` command has profiled token use and applied the cost levers in order, caching first. It must also be started in the directory that holds the evaluation.

```text
/claude-api cost-optimize
```

Then, from the evaluation's directory:

```text
/claude-api hillclimb
```

To trust the result, the developer holds back a split of flashcard cases that the search never reads and repeats the baseline run before the first change, so that run-to-run noise is known.